**Review notes on a hospital's HIPAA rollout plan for Claude Enterprise**

A hospital that will process protected health information (PHI) through Claude drafted this plan:

1. Enable HIPAA as a trial and switch it off if staff object.
2. Read the agreement and the guide afterward.
3. Let staff use PHI in Cowork and Claude Code from day one.

**Line 1.** A trial isn't possible. Once HIPAA is enabled and the Business Associate Agreement (BAA) is accepted, the change can't be reversed from organization settings. Certain organization-wide settings also reset to defaults, as detailed in the onboarding modal and the Implementation Guide.

**Line 2.** The order is backward, because both documents must be reviewed before acceptance. The Primary Owner opens Organization settings > Data and privacy > HIPAA Compliance and clicks "Enable," downloads and reviews the BAA, clicks "Next," does the same for the Implementation Guide, and finishes with "Accept and enable HIPAA," which accepts the BAA. To read ahead, request access to the Implementation Guide for HIPAA Entities on the Anthropic Trust Center. Requests from domains matching existing customer accounts get automatic approval. The guide is the authoritative list of each feature's status and holds the implementation requirements and technical specifications.

**Line 3.** Enabling HIPAA alone covers neither product. The Primary Owner must also apply the HIPAA configuration to Claude Code (local mode), which is Claude Code in the terminal and in the Code tab of Claude Desktop, and to Cowork (local mode), which is Cowork in Claude Desktop. Currently only organizations with an Anthropic account team can get it. Until then, Cowork is available but not covered. Claude Code is in the same position unless zero data retention (ZDR) is enabled, which only qualified accounts can have. Staff must keep PHI out of uncovered products.